Ravi connects Claude Code to his company's ticket tracker through an MCP (Model Context Protocol) server. He hand-edits values in the server configuration for every teammate, and when the tracker seems unreachable he guesses whether the server is healthy.

Three July 2025 Claude Code releases bear on his setup. Version 1.0.48 (July 10, 2025) added support for expanding variables in MCP server configuration, so values that differ per person can be variables rather than hand-typed text. Version 1.0.52 (July 18, 2025) added support for MCP server instructions. Version 1.0.58 (July 23, 2025) improved the server health status display in this command:

```
claude mcp list
```

Ravi can run it to read his tracker server's health status instead of guessing; the improved display requires 1.0.58 or later.